**Does a Claude fallback credit token always give a credit?**

*My request got no cache hits, wrote some text, then was refused. I have a token, so I figured the retry gets credited. And what if that retry is refused as well?*

Holding a token doesn't guarantee a credit. In the Claude API's fallback credit beta, a refusal can carry `fallback_credit_token` either because the request read tokens from the cache or because it produced output that another model can continue. Yours came from partial output alone. That kind of token lets the retry on the fallback model continue the response, but it credits nothing.

On the second question, a retry that is also refused can return a new token, so check `stop_details.fallback_credit_token` on that response too.